**`ant apply` vs. Terraform after an out-of-band model change**

*One team manages Claude Managed Agents definitions with `ant apply`, another with the Terraform provider. If someone changes a model directly through the API, do both tools react the same way?*

They react differently. After an agent is updated some other way, the next `ant apply` refuses to run. The next `terraform apply` does run, and it changes the model back.

Both teams avoid this by editing the definition they manage. In Claude Managed Agents (beta), the new `model` object, with the model's ID and each setting you chose, goes in the agent's file for `ant apply`, or in the agent's resource for the Terraform provider.